**Questions and answers: finding topics in Introduction to Claude Cowork**

These answers concern "Introduction to Claude Cowork", a course on Claude Academy.

**I have never used Claude Cowork. Where does the course begin?**
It begins with the group "Meet Claude Cowork". That group explains what Claude Cowork is, covers setup, describes what it can do for you, and finishes with handing it a first task.

**Where is setup taught?**
Setup has its own lesson, "Setting up Claude Cowork". It is the second lesson of "Meet Claude Cowork", between "What is Claude Cowork" and "What Claude Cowork can do for you".

**What are global instructions and projects for?**
The course presents both as ways to give Claude Cowork standing context, that is, context that stays in place for its work. They share a single lesson, "Standing context: Global instructions and projects", in the group "Make Claude Cowork yours".

**Does the course cover anything for the browser?**
Yes. "Claude in Chrome" is the first lesson of the group "Use Claude wherever you work".

**Is Microsoft 365 included?**
It is. "Claude for Microsoft 365" is the other lesson in "Use Claude wherever you work". Those two products, Claude in Chrome and Claude for Microsoft 365, make up that group.

**In what order do these topics come?**
The introduction and first task come first, standing context follows in the second group, and the Chrome and Microsoft 365 lessons come in the third.